**Q: I'm new to the Claude Agent SDK. Can I build an agent that answers questions from my Postgres database in plain English, or do I have to write the SQL myself?**

You don't have to write the SQL. Connect the agent to DBHub, a Model Context Protocol (MCP) server published as the npm package `@bytebase/dbhub`, and give it a natural-language prompt such as "How many users signed up last week? Break it down by day." The agent automatically discovers the database schema, writes the SQL query, and returns the results.

Restrict DBHub before you point it at real data. Its `execute_sql` tool runs whatever SQL the agent emits, writes included, unless you set `readonly = true` in DBHub's configuration file.